**How Claude Code handles a tool call with an overlong name**

A tool call named with more than 200 characters ends in a `No such tool available` tool error in Claude Code, and the conversation carries on. This happens because Claude Code, since v2.1.281, truncates the name to 200 characters at two points: on receiving the response and on loading a saved conversation. Truncation keeps the history within what the API accepts, which prevents `API Error: 400 ... tool_use.name: String should have at most 200 characters`.